**Checking another channel's routines**

You don't have to switch Slack channels to see the routines, meaning the standing work such as scheduled jobs, that Claude Tag runs somewhere else. Provided the other channel is part of your organization and you belong to it, Claude can send you its list. The answer is visible to you alone, which keeps those routines from being posted for everyone where you asked. Name the channel by mention or ID after the command, as in `@Claude !scheduled #other-channel`.